A backend developer sees her agent's input size leap by six figures on certain turns. She has been telling the agent to write shorter notes, and it has barely helped.

The notes are probably not the culprit. In the baseline run of the Claude Cookbook context engineering notebook (March 20, 2026), which used no context management, large tool results drove nearly all the growth. Four `read_file` calls in one turn took context from 1,058 to 166,043 tokens. Four more took it from 168,242 to 332,821. Each turn that called `record_finding` to save a note added only about 2,000 to 2,500 tokens.

The Claude API feature aimed at this pattern is tool-result clearing, which drops old, re-fetchable tool results while keeping the record that each call happened. To confirm the diagnosis first, she can log each tool result's size next to the per-turn context total, as the notebook's Python loop does.